`Part of the response never arrived` and `The response stream was malformed` are two causes that Claude Code names in its `The response above may be incomplete.` notice. The first means a stream event was dropped between the API and Claude Code, so a later event referenced content that never came; before v2.1.281, this ended the turn with `API Error: Content block not found`. The second means an event arrived for a content block that had already finished, or arrived damaged: invalid JSON, missing content, or content that doesn't match the event's type.